An organization that has a HIPAA-ready configuration or a hybrid deployment can't turn its Claude artifacts into desktop apps. Apart from those exclusions, Anthropic's changelog entry of November 24, 2026 says that every plan has the capability in Claude Desktop, on both Mac and Windows, although some organizations on Team plans and all on Enterprise plans begin with it off. The beta feature in question appears in an artifact's menu as "Install as app."